While a skill loads in Claude Code, it may run an injected shell command. Someone who wants to inspect that command first, and prevent it from executing when needed, can register a hook, meaning an automatically triggered handler of their own, at the point just before it runs. The event that fires there and allows the command to be blocked is named `PreSkillShellCommand`.